Your application may want to tell Claude something more, such as "also compare two sources," in the middle of a Claude Messages API tool loop where a server tool call like web search has not run yet. Hold that input. Adding it after the `tool_result` blocks would end the turn early and fail with a 400 error. Carry on with the follow-up requests, and check each response. The moment to send the held input, as a fresh user message in the existing `messages` list, comes when `stop_reason` is neither `tool_use` nor `pause_turn`.